**Q: Aren't Claude skills just text instructions? I don't see how installing one could be risky.**

Skills can be more than text. A skill may include third-party packages and software, or instruct Claude to install them, for Claude to use when completing a task.

Two risks are the most significant. Prompt injection allows Claude to be manipulated into executing unintended actions. Data exfiltration, meaning data being leaked out, can be caused by malicious package code or by prompt-injected data leaks.

Anthropic has implemented several mitigations for these risks, but you should still install skills only from trusted sources.